A backend developer has fixed a small bug in his clone of the Anthropic SDK for Java and would like to check his code against the project's style tools before opening a pull request. He is looking for a single command to do it.

The anthropics/anthropic-sdk-java repository provides one:

```bash
./scripts/lint
```

The script runs two tools, ktfmt and detekt. The repository extends detekt with its own rules in the `anthropic-java-detekt-rules` module, which cover the "Kotlin source, Java callers" interop conventions that built-in detekt rules can't express. If detekt reports a finding that he does not fix, there are two ways to suppress it: `@Suppress("RuleId")` at the declaration for a permanent, intentional exemption, or the baseline files `config/detekt/baseline-*.xml` for pre-existing violations to fix later.